When a button is missing on a theater's box-office site, the automation library under a seat-finder agent throws a long, noisy exception. The developer doesn't catch it, and the agent on `claude-sonnet-5` keeps running with the raw message in its transcript.

Here is what the SDK browser toolset (beta) does with it. An exception from a driver member, meaning one of the browser actions, that is neither `ToolError` nor `ToolsetUsageError` becomes an error result. Claude reads `ClassName: message` in Python or `Error: message` in TypeScript, any local paths stay visible, and the run continues.

To choose the wording, catch the exception in the member and raise `ToolError` (throw it in TypeScript):

```python
try:
    click_seat_button()  # your own driver code
except Exception:
    raise ToolError("The seat button wasn't found on this page.")
```